**`BrowserReadPageFilter` and the `filter` input**

`filter` is the `read_page` input, typed `BrowserReadPageFilter`, that decides which elements appear in the accessibility tree returned by the Claude Messages API's browser toolset. It accepts two values. With `"interactive"`, only interactive elements are included. With `"all"`, off-viewport elements are included in addition. Omitting the field gives every visible element.

```
BrowserReadPageFilter = "all" or "interactive"
```